Before a hearing, a junior associate is told only the judge's name and the name of the opposing company. She has no case number and needs to find related matters. With the Bloomberg Law plugin for Claude, she does not have to begin from a case, because the plugin searches court dockets across six things: cases, parties, courts, judges, filings, and keywords.

She can look by party for the company, by judge for the person presiding, or by keyword for the issue in dispute. These searches run over Bloomberg Law's collection of federal and state court dockets, reached through Bloomberg Law MCP. The plugin's tool list includes BLAW__docket_search for this work.